`CLAUDE_CODE_DISABLE_UNKNOWN_MODEL_WINDOW_ENFORCEMENT` restores an older Claude Code behavior for sessions running on unrecognized model IDs. Version 2.1.223 changed auto-compact so that such sessions are kept within the assumed context window, where previously they were allowed to grow past it. Setting the value to 1 brings back the previous behavior:

```
CLAUDE_CODE_DISABLE_UNKNOWN_MODEL_WINDOW_ENFORCEMENT=1
```